To find Claude's answer after triggering a GitHub workflow with `@claude`, return to the issue or pull request where you wrote the mention. The response arrives there as a new comment, while the repository's Actions tab shows the run itself. Replying on the originating issue or pull request is the behavior of the Claude Code GitHub Action (`anthropics/claude-code-action`) in cloud provider setups on Amazon Bedrock, Google Cloud's Agent Platform, and Microsoft Foundry.